**Running self-hosted Claude Managed Agents on Docker Compose. I set `serve: false` under `risk_detection` in the settings file, but risk detection seems unaffected. What could be winning over my setting?**

Look in your `.env` file for a line that sets `CMA_RISK_DETECTION__SERVE`. On Docker Compose, that line overrides the value in the settings file, so your `serve: false` doesn't take effect while it's there.

Delete the `CMA_RISK_DETECTION__SERVE` line, keep this in the settings file, and follow the Docker Compose restart step:

```yaml
risk_detection:
  serve: false
```

Before you do, resume any paused agents that should run again. The console can't resume them after risk detection is turned off on the server.